**Q: When I'm working with the Zoom plugin's rest-api skill, my habit is to take Calendar path names from the reference file and use the examples only to see how calls fit together. Is that the intended split?**

Yes, that matches what the plugin says. In the partner-built Zoom plugin from anthropics/knowledge-work-plugins, the file `references/calendar.md` is meant for endpoint discovery and inventory of the Zoom Calendar API. It refers readers to the rest-api skill's `examples/` directory (written there as `../examples/`) for orchestration patterns, and it states that those examples are not the canonical source of path names. So a path such as `/calendars/{calId}/events/quickAdd` should be taken from the reference, which mirrors Zoom's official OpenAPI document, and not copied out of an example.